Two subsidiaries share one car-rental assistant. One deploys on Claude Models on Google Cloud (Google managed), the other on Microsoft Foundry (hosted on Anthropic). Both paste branch-closure notices into the customer's own message, where they are ordinary user text.

A mid-conversation system message is the better carrier: an entry with `role: "system"`, appended to `messages`, is applied as a system instruction and preserves the cached prefix.

```json
{"role": "system", "content": "The airport branch is closed. Suggest the downtown branch."}
```

Both platforms offer it through the Messages API on the same thirteen models: Claude Fable 5.2, Claude Mythos 5.2, Claude Fable 5.1, Claude Mythos 5.1, Claude Fable 5, Claude Mythos 5, Claude Opus 5.6, Claude Opus 5.5, Claude Opus 5, Claude Opus 4.8, Claude Sonnet 5.6, Claude Sonnet 5.5 and Claude Haiku 5.5. Microsoft Foundry (hosted on Azure) has a separate, shorter list.